Ingrid wrote a check that rejects edits to generated files and placed it in her agent's approval function. After a teammate pre-approved `Edit` to speed things up, generated files started changing again, and the check never ran.

In the Claude Agent SDK, the `canUseTool` callback handles calls that still need approval. A call that was already approved by an allow rule, by `acceptEdits` mode, or by `bypassPermissions` mode silently skips the permission checks inside that callback. The teammate's TypeScript change was enough to cause it:

```typescript
const options = {
  allowedTools: ["Edit"]
};
```

To check those calls, Ingrid should move the logic into a `PreToolUse` hook. Hooks are the first step when Claude Code evaluates a tool request, they can deny a call outright, and a `PreToolUse` hook runs for these auto-approved calls too.